**Web UI for MCP Inspector V2: when, and what counts as done?**

The target in the Inspector V2 Working Group charter is the end of Q1. Done means that the Web Inspector UI is complete, with its "dumb" components wired to real MCP and Inspector Core interfaces. The Web Inspector UI is the browser-based front-end of Inspector V2, built on Mantine and TypeScript, and Inspector Core is the shared-code architecture that supplies common MCP and protocol interfaces to every Inspector front-end. Don't read this date as the release date. Having Core merged to `v2/main` and working end-to-end with the Web UI is a separate end-of-Q2 criterion, as is general availability.